To execute just one eval case for a Claude Code plugin instead of the full suite, point the command at that case's file. Claude Code loads the enclosing plugin and runs that single case. Either of two files works as the target of `claude plugin eval`: the case's `prompt.md` or its `case.yaml`. Replace the placeholder path below with the real one.

```bash
claude plugin eval path/to/prompt.md
```

The command is part of Claude Code v2.1.269 and later.